Suppose an agent needs to list a directory and edit a file, and the sandbox where that happens is one that your own team operates. The program that collects this job from the server and runs the shell and file tools is called a worker. Running the sandboxes yourself, together with the server and its database, is the arrangement named self-hosted Claude Managed Agents. To obtain it, ask your Anthropic account team for access.